# Claude Approvals: what it is and how it starts

Claude Approvals is a check that runs on GitHub pull requests and reports who still has to approve. Its behavior comes from a policy file, a YAML file that sets which approvals a pull request needs. The feature is switched on per repository, by committing that file at `.claude/approvals.yml` in the repository's root on the default branch. That commit is also the point where costs can begin: once the file sits on the default branch, Approvals can start billing.

Three things must be in place for setup. The Claude organization has to qualify for Approvals and hold usage credits, which pay for the model runs that a policy starts. The Claude GitHub App has to be installed on the repository and linked to that organization. The person doing the setup needs permission to merge into the default branch.

Two starter policies exist, and the choice between them turns on one question: may Claude approve?

| Starter policy | Usual requirement once enforced | Claude's role |
|---|---|---|
| Let Claude approve when Code Review passes | Only the author, if the pull request passes Claude's review | Can approve |
| Keep two people on each change | One person besides the author | Only comments |

Neither policy is enforced on day one. Each contains the line `mode: observe`, which puts it in observe mode. In that mode the **Claude Approvals** check displays the decision that the policy would make, and the check normally counts as passing. A team can therefore compare the policy's decisions with those of its own reviewers before the check is able to block a merge.